`max_tokens`, `stop_sequences`, `stream`, `metadata` and `service_tier` can take a different value on each turn of a message thread, the beta Claude Messages API feature that holds a conversation on the server between requests. The same freedom applies to other fields that are neither create-only (`system`, `tools`) nor fixed (such as `model` and `thinking`, which stay the same throughout the thread). The `fallbacks` field is a special case with its own rules, so it does not simply belong to this group.